**Using the SDK worker, still no traces. What's missing?**

*Python `EnvironmentWorker`, self-hosted Claude Managed Agents sandbox. Tools run fine. Nothing shows up in my OpenTelemetry backend.*

Check two conditions, since the worker emits tool spans once both hold. First, a tracer provider must be registered in the worker's own process. Registering one only in the application that creates sessions doesn't meet that condition. Second, the sandbox must be able to reach your tracing backend. Egress in a self-hosted environment is whatever your VPC or firewall allows, so confirm that the route is open. The same two conditions apply to the TypeScript and Go workers. With both in place, expect tool spans under one `anthropic.environment.work` span for each work item.